A help-desk product summarizes long support histories, and its developer wants a cheaper model than the $10 / $50 per million tokens (input / output) of Claude Fable 5, without shrinking what fits in a request.

Two current models keep the same limits at lower prices. Claude Opus 5.6 costs $4 per million input tokens and $20 per million output tokens, and Claude Sonnet 5.6 costs $2 and $10. Each has a 1M-token context window and 128K max output. Both use adaptive thinking that is always on, meaning the model decides how much to think, steered by the effort parameter. Both have a reliable knowledge cutoff of October 2026.

One default changes with the switch. On the Claude API, effort defaults to `medium` for Claude Opus 5.6 and Claude Sonnet 5.6, whereas Claude Fable 5 defaults to `high`.